Every request from a warehouse inventory agent carries the same dozen tool descriptions to Claude through Vertex AI. The logistics developer who owns it wants Claude to stop reprocessing them and wonders whether each of the twelve needs its own marker.

One marker is enough. Prompt caching stores processed content so that later identical requests can read it, and tool schemas are cached by adding a `cache_control` field with the value `{"type": "ephemeral"}` to the last tool in the list. In Python:

```python
tools_clone = tools.copy()
last_tool = tools_clone[-1].copy()
last_tool["cache_control"] = {"type": "ephemeral"}
tools_clone[-1] = last_tool
params["tools"] = tools_clone
```

Here `tools` holds the tool schemas and `params` holds the request parameters. The first request writes the schemas to the cache, as long as they reach the minimum length. Editing even one character of a tool description invalidates that entry.